**Q: Which tools does the Voltn connector give Claude for locating and opening content?**

The Claude marketplace listing for Voltn, a European file sharing and collaboration platform, names several tools for finding, browsing and reading content. For finding and browsing, they include `search`, `browse_folder`, `list_roots` and `recent_files`. Two tools have names that refer to paths, `resolve_path` and `get_path`, and there is also `file_info`. For reading and retrieving files, the list has `read_file`, `download_file` and `get_download_url`. These ten sit alongside the connector's other tools for organizing files, tracking activity, and managing shares and deposit links.